**Targeting a specific Claude Code tool with a hook**

A hook meant to run only ahead of shell commands, file operations, or web lookups in Claude Code selects them by tool name. Shell tools are `Bash` and `PowerShell`; file and search tools include `Read`, `Write`, `Edit`, `Glob`, and `Grep`; web tools are `WebFetch` and `WebSearch`. `Agent`, `Workflow`, `AskUserQuestion`, `ExitPlanMode`, and MCP tool names also work. The event that matches this way is PreToolUse, and calls to `EndConversation` never trigger it.